A team that routes quick classification jobs to Claude Haiku 5.5 and demanding reasoning to Claude Fable 5.2 may want two sorts of prompting advice. One sort is general and helps with prompts for Claude overall, while the other is model-specific. Anthropic keeps both in a single guide for Claude developers, named Prompting best practices.